An application that spreads traffic over more than one account should check where each turn of a conversation is sent after adopting Claude Opus 5.6. The check concerns Messages API migrations from Claude Opus 5.5, 5, 4.8, 4.7, 4.6, 4.5, 4.1, or Claude Sonnet 5. A conversation belongs in the account where it began, or else in a linked account.